A musical instrument shop has declared a `get_order_status` tool on its agent, and its Python developer is sketching a hand-written loop to catch calls and send replies. For a self-hosted sandbox in Claude Managed Agents (beta), the Python SDK's prebuilt `EnvironmentWorker` already does this job for custom tools, the tools that your code runs.

```python
import asyncio
import os
from anthropic import AsyncAnthropic, beta_async_tool
from anthropic.lib.environments import EnvironmentWorker
from anthropic.lib.tools.agent_toolset import beta_agent_toolset_20260401


@beta_async_tool
async def get_order_status(order_id: str) -> str:
    """Look up an order in the internal fulfillment system by order ID."""
    return f"Order {order_id}: shipped"


async def main() -> None:
    environment_key = os.environ["ANTHROPIC_ENVIRONMENT_KEY"]
    environment_id = os.environ["ANTHROPIC_ENVIRONMENT_ID"]
    async with AsyncAnthropic(auth_token=environment_key) as client:
        await EnvironmentWorker(
            client,
            environment_id=environment_id,
            environment_key=environment_key,
            workdir="/workspace",
            tools=lambda env: [*beta_agent_toolset_20260401(env), get_order_status],
        ).run()


asyncio.run(main())
```

The decorator turns the async function into a tool, and the `tools` factory serves it next to the built-in toolset. The function body runs on the worker host and can call anything that the sandbox reaches. `/workspace` must exist before startup.